A backend developer in Melbourne is drawing an architecture diagram for a support tool that calls the Anthropic API. He draws one arrow to a box labeled "United States" and asks a colleague whether every request really goes there.

His diagram is too simple. By default, Anthropic may route customer traffic from its commercial products, such as Claude Enterprise and the Anthropic API, to select countries in the US, Europe, Asia and Australia. This default applies unless Anthropic and the customer have agreed otherwise or the customer has given other instructions. His team has done neither, so the arrow for requests should cover all four areas. The US box is still correct for one thing: the data itself is stored in the US. He relabels it "storage" and adds a separate note for routing.